A token with no stated expiry gets sent but never kept by a self-hosted Claude Managed Agents server. With the `oauth_exchange` credential supplier, the server passes such a token to your model gateway and then requests a new one for each later model call. This happens when two things are missing together: `expires_in` in the reply from your OAuth token endpoint, and an `exp` claim in the token.